Ines runs a small wedding-planning studio and has connected her email to Claude. She is happy for Claude to read threads and draft replies, but she wants to approve every outgoing message herself, even on days when she lets Claude Cowork run with fewer interruptions.

The setting that fits is "Always ask," a permission placed on one specific connector tool, such as the tool that sends email. Claude is built to ask before each use of that tool, in chat and in Cowork, whether the approval mode is Manual, Auto, or Skip. Dispatch and research don't fully support it yet.

Ines may not see the option right away: it is rolling out gradually on Pro, Max, Ultra, Team, and Enterprise plans. On Team and Enterprise plans, the organization's settings take priority, so members might not be offered it.